Directing a command of the Anthropic CLI (`ant`) at a specific API host is a matter of one option on the command line. You give the host's URL as the value of the global `--base-url` flag, and it overrides the host that `ant` would otherwise contact for the Claude API. In the message request below, the flag names `https://api.anthropic.com` as the host:

```sh
ant messages create --model claude-opus-5-6 --max-tokens 1024 --message '{role: user, content: "Hello"}' --base-url https://api.anthropic.com
```